**Which event carries a finished run's report to the agent?** *I log everything on a Claude Managed Agents (beta) session with dynamic workflows. The agent starts talking after a run ends, but I never see what prompted it. In archived sessions it says nothing.*

You won't find one. After each `workflow_run.status_ended`, the server sends the agent an ending notice and the agent takes a turn on it. The notice isn't an event on any stream, but the events of the agent's turn are, which explains your log.

The quiet archived sessions are also correct. A run that ends because the session was archived or terminated gets no notice and no agent turn, and `session.status_terminated` follows instead. Don't wait for a wrap-up message in that case.